**Detecting Security posture changes with a SIEM**

The Compliance API Activity Feed on Claude Platform records changes to an organization's Security posture. Once a security information and event management (SIEM) system stores those activities, rules in the SIEM can alert on them. Anthropic offers five sample rules, written as plain descriptions with queries in no particular query language. They look for an accepted risk, a control attested as Failed, an editor outside an allowlist, a burst of changes by one person, and an attestation that ended automatically. Every one of the five reads the same activity type, `org_security_control_attestation_updated`.

Three habits apply before any rule is written.

The first concerns time. A rule normally covers the period since its last completed run, and that period is measured by when you stored each activity. The samples call this moment `stored_at`, which is a field of your own and not one that the Activity Feed supplies. Using `created_at` for the range is unsafe because an activity can arrive late.

The second concerns counting. Any rule that counts activities deduplicates them by `id` first.

The third concerns evidence. A rule fires on an activity that you stored and never on one that is missing. A missing activity has two possible explanations: it may still be on its way, or the change may be of a kind that the Activity Feed does not record. Neither case shows that nothing happened, so absence makes a poor trigger.